**Q: I opened a hillclimb `report.html` in an editor, and some transcript text has been replaced by odd values starting with `\u0001S:`. Is the file corrupted?**

The file is fine. Those values are references into `strtab`, a string table in the data embedded in `report.html`:

```ts
strtab?: { [key]: string }
```

Strings of 1 KB or more that repeat across transcripts are stored once in `strtab`, and each occurrence is written as `"\u0001S:<key>"`. The script `hc-adapt.js` resolves the references when the report loads.

The table belongs to the `report.html` embed only. It never appears in `state.json`, the handoff file between the hillclimb adapter and the renderer, so a custom adapter's state file shouldn't contain it.